`event.type()` supplies the label in the Anthropic Java SDK's polling loop for Claude Managed Agents, a beta API. The loop lists a session's events, iterates them through `autoPager()` and writes one entry per event: the type, a colon, and then the event object itself.

```java
for (var event : client.beta().sessions().events().list(session.id()).autoPager()) {
    System.out.println(event.type() + ": " + event);
}
```

Here `client` is the SDK client and `session` is an existing Managed Agents session. The loop calls `list` rather than `streamStreaming`, so it opens no server-sent events stream.